The report-only-systems rules in Anthropic's Claude for Financial Advisors plugin, written for portfolio systems that run reports but return no structured holdings, address report links that stop working. If the advisor comes back to a link and it no longer works, the rules tell Claude to run the report again rather than troubleshoot the link. The new run is confirmed with the advisor first, in the same way as any other report run.